**Newest first or oldest first**

By default, the Claude Compliance API activity feed at `GET /v1/compliance/activities` starts with the most recent activity and works backward through `created_at`. An incremental sync needs the reverse, beginning with the oldest records and moving forward in time. The switch between the two is the `order` query parameter: leaving it out gives `desc` (newest first), and sending `asc` gives oldest first.

```
GET /v1/compliance/activities?order=desc
GET /v1/compliance/activities?order=asc
```